The CMS Coverage Connector for Claude, which provides access to Medicare Part B coverage policies from the CMS Coverage Database, lists eight tools on its Claude marketplace page:

```
get_contractors
get_ncd
sad_exclusion_list
search_articles
search_lcds
search_nca_cals
search_ncds
whats_new_national
```

In the connector's description, NCD stands for National Coverage Determination and LCD stands for Local Coverage Determination, the two policy types it names.